**A letter to a colleague in finance about the Files API line item**

Dear Marta,

You asked why our Claude bill rose in the month when we began storing contracts in the Files API, given that I had called it free. Both things are true, and the distinction lies in which action is charged.

Five operations carry no charge: uploading a file, downloading one, listing files, reading a file's metadata and deleting a file. The cost appears when a Messages request refers to a stored contract by its `file_id`. The file content used in that request is priced as input tokens. Storing the contract saves us from sending it again, but asking Claude about it is still billed.

You also asked what ceilings we could hit. There are four to keep in view.

The first is speed. File-related calls are limited to approximately 500 requests per minute, and a higher limit is requested through sales@anthropic.com.

The second and third concern storage. A single file may be up to 500 MB, and the API answers anything larger with a 413 "file too large" error. Our organization as a whole may hold 1 TB, and reaching that produces a 400 "storage limit exceeded" error instead.

The fourth is the context window, the amount of material that fits in a request to the model. A file can be accepted for storage and still be too big to use. A 500 MB plain text file sits within the upload limit, yet a `/v1/messages` request that references it is refused with a 400 error.

Regards,
Idris